**Q: Which Claude for Small Business commands help with prospecting and keeping an eye on marketing?**

For prospecting, use `/grow-pipeline` and `/call-list`. Together they find prospects that look like your best customers, write outreach in your voice, and tell you who to call today. For marketing, `/marketing-monday` reports three things: what's working, what customers are saying, and what competitors changed. All three commands are among the growth workflows in the Claude for Small Business plugin, listed alongside `/speed-to-lead`.